**Getting the reply to a message**

Ingrid has created a session for a museum-guide agent and looks for one call that takes a question and returns an answer. Claude Managed Agents, in public beta, works differently: sessions are event-driven. The application sends a user message, then streams events until the session goes idle.

In the Anthropic Python SDK, she opens the stream, sends the message inside it, and reads what arrives. Here `client` is an `Anthropic()` client and `session_id` identifies her session:

```python
with client.beta.sessions.events.stream(session_id) as stream:
    client.beta.sessions.events.send(
        session_id,
        events=[
            {
                "type": "user.message",
                "content": [{"type": "text", "text": "Which gallery should I see first?"}],
            }
        ],
    )
    for event in stream:
        if event.type == "agent.message":
            for block in event.content:
                if block.type == "text":
                    print(block.text)
        elif event.type == "session.status_idle":
            break
        elif event.type == "session.status_terminated":
            break
```

The reply text comes from the text blocks of `agent.message` events. The loop ends on any idle event or on termination.